How can a spreadsheet-cleanup app show what its agent is doing during the quiet stretches between messages? The developer tried instructing the agent to announce each step in words and then searching the text for phrases, which is fragile.

Claude Managed Agents reports tool activity directly on the session's event stream. When the agent uses a tool, a Go program built on the Anthropic SDK receives an `anthropic.BetaManagedAgentsAgentToolUseEvent`, and `event.Name` holds that tool's name. Adding one case to the type switch is enough to drive a status line:

```go
// stream comes from client.Beta.Sessions.Events.StreamEvents
for stream.Next() {
    current := stream.Current()
    switch event := current.AsAny().(type) {
    case anthropic.BetaManagedAgentsAgentToolUseEvent:
        fmt.Printf("\n[Using tool: %s]\n", event.Name)
    }
}
```

Because the agent's words arrive separately as `BetaManagedAgentsAgentMessageEvent`, the status line and the conversation never need to be untangled from one text.